**When I write model answers for a Claude customer service prompt, how should each one end? Is there a pattern in Anthropic's samples?**

There is. In the `EXAMPLES` string of Anthropic's Python Acme Insurance chatbot, each of the first four sample replies answers the customer and then closes with a follow-up question:

- Commercial insurance: "Would you like to know more about these offerings?"
- Business hours: "How else can I assist you today?"
- Car insurance: "Would you like more details on any of these coverages, or do you have specific questions about insuring your vehicle?"
- Electric car insurance: "Is there a specific electric vehicle you're looking to insure, or would you like more details on any of these coverages?"

The fifth reply, about a quote, differs. It ends with a statement about using the quoting tool.